**Q: During cleanup I was going to delete the `structured-outputs-2025-11-13` beta header from our old Claude Sonnet 4.5 code, now running on Claude Sonnet 5.6. Any risk?**

There is if the request still uses `output_format`. That parameter is deprecated, and on Claude Sonnet 5.6 it returns a 400 error whenever the `structured-outputs-2025-11-13` beta header is absent.

Move the value first. Its new home is `output_config.format`, spelled differently in some SDKs:

| SDK | Field |
|---|---|
| Ruby | `output_config.format_` |
| Java, PHP | `outputConfig.format` |
| C#, Go | `OutputConfig.Format` |

Once the value lives there, delete `output_format` from the request. Structured outputs code carried over from Claude Haiku 4.5 needs the same change as code from Claude Sonnet 4.5.